**Delete one entry, keep the rest**

Exactly one deletion is part of finishing the egress policy on a running Helm stack for a Claude Enterprise MCP tunnel: the forward proxy's temporary entry. Clearing the whole value would be a mistake, because its other entries are meant to remain. Hold off until the tunnel client's `doctor` check has shown that each pod uses the forward proxy. The chart value from which the forward proxy, and nothing else, is taken out is `networkPolicy.egress.mcpServers`.